Five versions into tuning a research-digest generator on Claude, a developer starts measuring whether each summary cites its papers correctly. Version six gets a citation figure. The five earlier versions and the baseline have blanks, yet he is ready to declare six the best at citing.

That comparison has only one side. In eval hill-climbing with `/claude-api hillclimb`, a metric introduced partway through the loop is applied backward: the existing variants, meaning the versions already tried, are re-graded in place with the updated grader. Old and new variants then carry the same measurements, and the comparison is apples-to-apples.

The re-grade is one part of putting the metric on record, alongside adding it to the runner's grader, declaring it under `metrics` in `_state.json`, and rebuilding the report and status table. He recommends a variant only once all of that is finished.